**Q: Typo'd a `mode` value in one credential entry of our managed Claude Code settings. Does the whole `sandbox.credentials` block get thrown out?**

Only the broken entry goes. In managed settings, Claude Code strips any `sandbox.credentials` entry whose `mode` it doesn't recognize, or whose `path` or `name` is invalid, so that entry no longer protects anything. An entry that fails validation in some other way, while keeping a valid `path` or `name` and a `mode` of `mask` or `deny`, is degraded to `deny` instead.

Either way Claude Code issues a warning, and every other valid entry in the block continues to be enforced against sandboxed commands. Fix the spelling so the stripped credential is covered again.